**Too many regional hostnames, too much of one site**

A weather data startup runs a separate subdomain for each region, and its developer keeps a growing list that he updates whenever a region launches so Claude can reach it. On another vendor's host, he wants Claude to use only the public reports area.

Domain entries in a Claude Tag Bundle, which allow or block Claude's requests to named hosts, handle both needs. To match subdomains, an entry uses a wildcard host, which replaces the hand-kept list. To match only some paths, an entry adds path patterns, held in the `path_patterns` field of its `match` object. Once an entry allows only some paths, Agent Proxy, Claude Tag's network layer, refuses unmatched requests to that host. The Claude Tag API is in beta and available to Claude Enterprise organizations only.